An indie game studio generates dialogue for non-player characters with Claude Fable 5. The game launches in February 2027, the writers have tuned every character's voice against this model, and the producer asks whether it will still be there on launch day.

Anthropic's retirement commitment for Claude Fable 5 (`claude-fable-5`) answers the question: the model will be retired no sooner than June 9, 2027, one year after its release on June 9, 2026. A February launch falls inside that period. The date is an earliest possible retirement, so it neither fixes the actual shutdown day nor promises availability afterward. Because Claude Fable 5 is already a legacy model and Claude Fable 5.2 is the current Fable model, the studio can launch as planned and test its dialogue prompts on Claude Fable 5.2 before June 9, 2027.